**Q: I'm new to marketing and about to run `/campaign-plan`. When it describes a campaign's audience, what does it actually look at?**

The campaign-plan skill, part of the marketing plugin in Anthropic's knowledge-work-plugins repository, defines an audience along four dimensions. Demographics covers role or title, seniority, company size and industry. Psychographics covers motivations, pain points, goals and objections. The behavioral dimension asks where people consume content, how they buy, and what they have engaged with before. Buying stage asks whether they are unaware of the problem, researching solutions, or ready to buy. The skill wants the audience defined with enough specificity to guide the campaign's messaging and channel decisions.